**Q: Added the Claude Science plugins, but no analysis will run. Is there a setting I missed?**

Check **Create and edit files**. That setting lets Claude run code, and without it Claude Science can't run analyses or skills in chats. If you don't see that label, look for **Code execution and file creation**, which is the name the same setting has in some accounts.

Reviewing this setting is part of Claude Science setup, and it comes after you choose which sets of plugins to add. Also confirm that you added the **Claude Science: Research and analysis** set, because running an analysis requires it.